The maintainer of a command-line mail tool plans a new option for sending later. There is no screen to draw, only a line the user types and a line the program prints back.

In the html-plan plugin, a behaviour whose output is text, such as a CLI, a log or a generated file, is shown either as a `doc-mock` with `frame="terminal"` or as a `doc-code` of the output. `doc-mock` renders real HTML in a frame, and its terminal frame is a dark mono surface. Its helpers are `<b>` and the classes `.dim .g .r .y .b .m .o .inv .box`. The width should stay at `w` ≤ 480, about 55 columns.

```html
<doc-mock frame="terminal" title="postbox" w="470"><template><span class="dim">></span> postbox send --at "mon 8:00"
<span class="g">✓</span> Scheduled for <b>Mon 8:00</b></template></doc-mock>
```